**New model, same beta headers**

Redeeming a refusal's credit token on another Claude model (fallback credit, in beta) changes the `model` field but not the set of betas. A beta sent on the refused request stays on the retry, and one that was absent stays absent, even if it seems suited to the new model. A few betas are exempt. Among them are those that enable the token: they may differ between the calls, although the retry can't go without one. These are the `server-side-fallback` and `fallback-credit` betas.